**Another team wants our retired EFS bucket for their own customer-owned storage. Anything to do first?**

*The storage destination is deleted, so I assume Anthropic cleared everything out.*

That assumption is wrong. With Enterprise Frontier Safeguards (EFS, in beta), deleting a storage destination removes Anthropic's record of the Amazon S3 bucket and nothing from the bucket itself. Transcripts, Safety Cases, and your team's responses can still be in there, and anyone with access to the bucket and its key can read them.

Empty the bucket before anyone uses it for customer-owned storage again. The bucket keeps versions, so emptying it has to include earlier file versions as well as the current objects. Also treat the bucket name, KMS key, and IAM roles as tied to your organization once a workspace has used the bucket.